**If I self-host sandboxes for Claude Managed Agents, can one session see files left behind by another?**

The pattern to look at is sandbox-per-session. A self-hosted sandbox is the place on your own infrastructure where an agent's session runs, and in this pattern each session starts in a fresh one. That sandbox can have its own filesystem, its own resource limits, and its own network controls, so each session can be given a separate place to write files and separate rules about what it may use or reach.

Claude Managed Agents is in beta on both the Claude API and Claude Platform on AWS. The beta header is `managed-agents-2026-04-01`.